**Questions and answers on "Connectors: put Claude to work in the tools you use every day"**

*Who arranged this webinar, and for when?*
Anthropic scheduled it with its partner Andela as a live session for December 18, 2026. The time slot was 10:00–11:00 AM PT, and live Q&A was to follow the 60-minute session.

*Which tools does it deal with?*
Its topic is connecting Claude to tools people already use: email, calendar, files and chat. The links between Claude and those tools are called connectors.

*How was it going to show that context matters?*
By a direct comparison. Attendees were to see the same request answered with access to the user's work and also without that access. The session was then to explain why the gap between those answers changes what a user can trust.

*What was it set to teach about asking Claude to act?*
The planned lesson concerned the wording of the request. A request for action, as Anthropic and Andela described it, says "what to do, where to do it and what you want to review first." The first element names the task, the second names the place where the work happens, and the third names what the user wants to check beforehand.

*Who was listed to speak?*
Two featured speakers were named: Ethan Abrams, of Customer Success at Anthropic, and Cory Hymel, Andela's Head of Research.